`ParticipantUsage` is the struct that the C++ `UsageTracker` in the partner-built Zoom plugin's minutes-calculation guide keeps for each Video SDK user. It holds a name, `joinTime`, `leaveTime` and a `hasLeft` flag, with times taken from `std::chrono::system_clock`, and it lives in a `std::map` keyed by user ID. `calculateTotalMinutes()` sums each duration after `duration_cast<std::chrono::minutes>`, ending at the current time when `hasLeft` is false.

```cpp
struct ParticipantUsage {
    std::wstring name;
    std::chrono::system_clock::time_point joinTime;
    std::chrono::system_clock::time_point leaveTime;
    bool hasLeft = false;
};
std::map<std::wstring, ParticipantUsage> participants;
```